A customer-support platform lets a ticket thread pass from one model to another partway through, sending only the latest few messages at the handoff. It also keeps an archive of old threads and reruns them from a separate testing account. The threads come from Claude Sonnet 5, and the target is Claude Sonnet 5.6.

Two migration steps change these practices. The first applies to every starting model: send the full history when a conversation changes models. The handoff request to the Messages API should carry the whole thread.

The second concerns the archive. Replay stored conversations through the account that produced them, so the reruns move out of the separate testing account. This replay step applies when migrating to Claude Sonnet 5.6 from Claude Sonnet 5, Claude Sonnet 4.6, Claude Sonnet 4.5, Claude Sonnet 4, or Claude Haiku 4.5.